A managing partner has a meeting tomorrow with an institution that allocates capital to his fund. He has not spoken with them in months, does not remember what colleagues last sent them, and tends to leave his meeting notes unfiled.

Anthropic's guide "The AI investment firm" describes an agent that works on both sides of an allocator meeting. Before the meeting, the agent compiles three things: the relationship history, recent communications, and likely questions. Afterward, it logs the notes and follow-ups in the CRM, the firm's customer relationship management system. For the partner, the compiled material covers what he needs going in, and the logging step puts the meeting's notes and follow-ups on record. The guide places this in its investor relations use case on preparing for meetings and handling investor requests.